Evaluating a Claude ticket router involves measuring results such as accuracy and cost per classification against clear thresholds. For detailed guidance on evaluation, together with further example code for classification tasks like ticket routing, Anthropic has a page in the Claude cookbook. That page is the classification recipe, found at https://platform.claude.com/cookbook/capabilities-classification-guide.